**Plugin, MCP server, skills, `.mcp.json`: which part actually talks to my product?**

The MCP (Model Context Protocol) server does. In a Claude plugin, the pieces split the work this way:

- The **MCP server** is the part that reaches your product. You build it and you host it.
- The plugin's **`.mcp.json`** file points at that server.
- Any **skills** you include in the plugin teach Claude how to use the server.

So `.mcp.json` is a pointer to your server and does not replace it, and skills supply guidance on using it. If your plugin has to get at your product or its data, the server is the component that provides that access.